**We set `CLAUDE_STREAM_FIRST_BYTE_TIMEOUT_MS` for faster retries through our Claude apps gateway. I assume `API_TIMEOUT_MS` no longer matters and I can shrink it too?**

That assumption can cost you turns. The first-byte deadline, which requires Claude Code v2.1.307 or later on the developer's machine, only limits how long the first attempt of a streaming request waits for response headers. `API_TIMEOUT_MS` still matters when Claude Code re-sends the request. Keep it well above Claude Code's body idle timeout. If it isn't, a single re-send that goes unanswered can end the turn with the "No response from API" error. `API_TIMEOUT_MS` must also stay above the time the gateway takes to send the first bytes of a streaming response.